**Which endpoint shows the versions of an agent in Claude Managed Agents?**

List Agent Versions does. In the Claude Managed Agents beta API it is a GET request whose path contains the agent's ID followed by `versions`:

```
GET /v1/agents/{agent_id}/versions
```

Replace `{agent_id}` with the ID of the agent whose versions you want. Two nearby endpoints use the same HTTP method and are easy to confuse with it. List Agents is GET `/v1/agents`, and Get Agent is GET `/v1/agents/{agent_id}`. The `/versions` suffix after the agent ID is what selects the listing of that agent's versions.